**Glossary: Claude Managed Agents security terms**

These entries apply to Claude Managed Agents (beta, header `managed-agents-2026-04-01`). On Amazon Bedrock, some settings are unavailable or have other defaults.

**`allowed_domains`.** An allowlist of sites that each web tool carries separately. For `web_fetch`, include only the sites the agent needs. For `web_search`, include the sites whose results you want.

**`always_ask`.** A value of a tool's `permission_policy`, the setting for approving risky actions. The recommendation for most tools is `auto`. Pick `always_ask` instead if the tool changes something outside the sandbox that you cannot reverse, or if text relayed from an end user should not be sufficient to trigger the tool.

**`budget`.** A spending cap placed on each session and each deployment, sized to the expected cost of a run. Amounts are in cents, so "500" means $5.

**IP allowlist.** An optional, organization-level limit on the addresses that your requests can come from, set up by an organization admin. Consider it if you use the first-party Claude API and your organization's requests come from fixed public IP addresses under your control. Any address you miss can be locked out.

**Offline reviewer.** The other optional measure: a job that you run on a schedule to read the events of every session that went idle or terminated.

**Session.** A stateful resource. Its transcript remains until you delete it, so copy the events worth keeping into your own logs and remove sessions you are finished with.

**Zero data retention (ZDR).** Managed Agents is not eligible for it. The single exception is self-hosted Managed Agents under Legacy ZDR.